A user's chat `message_count` in the Claude Enterprise Analytics API can be larger for one project than in the unfiltered results. Unfiltered results place some of those messages under `chat_cowork_unified_metrics.sessions.message_count`, which explains the gap. The November 24, 2026 project fix, covering data from November 20, 2026 (UTC) on, can also bring more users, higher `distinct_conversation_count` values, and later `last_activity_date` values to project-filtered results. These effects appear when List User Activity is called with the `project_id` filter.